Every few days a doctoral student returns to Claude to work on her thesis about medieval trade routes, and every time she spends the first minutes retyping where things stand: which chapter is drafted, which argument she dropped, what remains unresolved. She would like a new chat to begin from the present state of the work.

According to its Claude marketplace listing, the xTiles plugin offers this. It can pull any xTiles project back into a Claude chat with its current state, "so the next conversation starts where the work left off." The listing says that such a project holds the next move, decisions, risks and open questions and stays up to date.

She adds xTiles from claude.com/marketplace/plugins/xtiles with "Add to Claude", turns a thesis conversation into an xTiles project, and pulls that project into later chats.